**Clearing, restoring, and redrawing the prompt**

Wiping everything typed into the Claude Code input took one shortcut from April 16, 2026, when version 2.1.111 assigned that action to `Ctrl+U` in place of its earlier delete-to-line-start behavior. Text removed this way could be brought back by pressing `Ctrl+Y`. For a full screen redraw, the release pointed to `Ctrl+L`, which gained the redraw on top of its existing job of clearing the prompt input.